**Q: I opened the `as-tool` example run in Anthropic's single-agent-loop-kit repository and found a PLAN.md. What is that file?**

A: It's the single loop plan that Claude Code wrote for the kit's support-desk example, a multi-agent support app, from an audit dated 2026-10-09. The file is `examples/support-desk/example-run/as-tool/plan/PLAN.md`. Its verdict table has a row for each agent: router, orders, shipping, returns, account, diagnostics and claims. Each row gives a verdict (`main`, `merge:<agent>`, `fold`, `as-tool` or `keep`), a one-sentence reason, the evidence and a confidence level. The measured results, token estimates and result lines were removed after the run. The run's README advises reading it after your own audit, because the plan gives away the verdicts.